**The model id changes between rounds**

If a Claude-powered app starts calling a different model id partway through eval tuning, its new scores can no longer be compared with the original unmodified run, and re-baselining is required. The same applies to a different repo commit or lockfile hash, altered local patches or stubs, or a changed set of disabled tools. Catching such shifts ahead of every round's run is the job of the environment fingerprint recorded at baseline time.